The extra migration steps for older Claude Opus models moving to Claude Fable 5.2 come in cumulative groups: 4.7 or earlier, 4.6 or earlier, 4.5 or earlier, and 4.1 or earlier. Every group that includes the current model applies. The Claude Opus 4.7 or earlier group has two steps for Messages API code. Remove any context-window beta header. Where code rebuilds the conversation history to update instructions, send a mid-conversation system message instead.